Claude in Microsoft Foundry is Anthropic's offering of its Claude models within the Azure ecosystem, and it is now generally available. Customers use it to build production applications and enterprise agents with Claude. The Azure authentication, billing and governance that a customer already has apply to this work, so Claude is deployed under the customer's existing Azure arrangements. Anthropic presents the offering as a way to "deploy frontier AI solutions safely and simply, using your existing Azure ecosystem."